**Seeing every history edit in one session instead of one 400 at a time**

By default, a Claude Fable 5.2 request fails with a 400 error when it returns a thinking block after earlier content was altered. To gather such edits into a log, applications that assemble `messages` themselves can let the session continue and record `input_transformations`, treating each `prefix_binding_mismatch` entry as a bug to fix. Continuing this way can raise output tokens, so it isn't a long-term production setting. It is enabled by sending the `thinking-binding-controls-2026-08-01` beta header and switching `prefix_mismatch_behavior` from `"error"` to `"drop_block"`.